**Deploying the Microsoft 365 add-in against your own cloud**

An IT admin may want the Claude for Microsoft 365 add-in to run against the organization's own cloud, meaning Vertex AI, Bedrock, or an internal gateway, instead of Anthropic's API. For that case, the claude-for-legal README points outside its own repository. The relevant tooling is separate, lives on GitHub in `anthropics/financial-services`, and is named `claude-for-msft-365-install`.